**Overlap and deduplication in MCP Registry syncs**

Overlapping sync windows and deduplication are two practices for an aggregator, a downstream service that copies data from the MCP Registry (in preview), when it syncs incrementally with the `updated_since` parameter of `GET /v0.1/servers`. The aggregator keeps a small overlap between one sync window and the next, and it deduplicates the results by server name and version. Together these keep retries and timestamp boundaries from losing updates.